`PROBE_JS_URL`, `PROBE_WASM_URL`, `PROBE_DOMAIN`, `PROBE_DURATION_MS` and `PROBE_CONNECT_TIMEOUT_MS` are the five optional `.env` keys that the Zoom plugin's probe-sdk skill reference lists for Zoom's Probe SDK. The reference labels them "app-level conventions": the SDK itself requires none of them. The Zoom plugin is a partner-built Claude plugin for Zoom integrations in the GitHub repository anthropics/knowledge-work-plugins, and every row of its table of these keys is marked Optional.